Priya has just joined a small team building a mobile tutoring app with live video. Her lead hands her an unfamiliar library and asks for a rough outline of its parts by the afternoon, so the team can divide up the reading.

The partner-built Zoom plugin in Anthropic's knowledge-work-plugins GitHub repository gives her that outline. The plugin is a Claude plugin for planning, building and debugging Zoom integrations, and its video-sdk skill includes a React Native module map. That map sorts the Zoom Video SDK for React Native into three areas:

1. The core wrapper, which is `native/ZoomVideoSdk` and the provider/hooks modules.
2. Helpers, which cover features such as audio, video, sharing, chat and recording.
3. Types and enums, which include the join/init config types and the error enums.

Priya can assign one area to each of three teammates.